**Messages starting `gatewayInternalNetworks in managed settings`**

When Claude Code's `/login` prints a message that opens with these words, the value of `gatewayInternalNetworks`, the managed setting that declares a network block for a Claude apps gateway, breaks a validation rule. The message states which rule. Claude Code refuses new gateway sign-ins on that machine for as long as the value stays invalid. Correct the named entry in the managed settings source you deploy, then run `/login` again.